**Q: An agent reads a file with a tool on self-hosted Claude Managed Agents. Does that text end up with the model's provider? And would switching to Microsoft Foundry keep Anthropic out of it?**

It does leave, and Foundry doesn't take Anthropic out. Each model call from the server carries the conversation so far: prompts, tool inputs, and tool results, so file text returned by a tool is included. The recipient is the inference provider, the service that answers model calls. That's the Claude API unless you configure another one.

With Microsoft Foundry as the provider, the server connects to Foundry instead of directly to Anthropic. Anthropic still operates the model and processes those calls, so only the connection path changes.